What actually bounds an unattended hillclimb round in a Claude app eval built with the claude-api skill? The security boundary is the allowlist entry that permits the runner command to execute without a person present. An edit inside `node_modules/`, or to a project file omitted from `_state.json.harness_paths`, falls outside the digest that `runner-scaffold.mjs` records. That digest, the harness-integrity sha, should therefore be read only as a signal that one of the digested files changed.